**I keep seeing "Leadfeeder" in the Claude marketplace and have no idea what the product is. Can someone explain it simply?**

Leadfeeder is a service that tells you two things about your website traffic: which companies are on your site, and how well each of them fits your ideal customer. That description comes from the Leadfeeder plugin's listing on the Claude marketplace. The plugin connects that service to Claude, so the visitor information Leadfeeder holds becomes something you can ask about in conversation. With it, you can have Claude identify high-intent accounts among those visiting companies, research them, find contacts, personalise outreach, and add companies to your lists.